Amara's bus-timetable bot already has a Go struct for its stop lookup, and she would rather annotate that struct than hand-write the JSON description Claude needs for the tool's arguments.

When using the Anthropic Go SDK, a short generic helper can produce an `anthropic.ToolInputSchemaParam` from any type. It relies on the `github.com/invopop/jsonschema` package and lives in her own code:

```go
type StopInput struct {
	Stop string `json:"stop" jsonschema_description:"The bus stop to look up."`
}

func GenerateSchema[T any]() anthropic.ToolInputSchemaParam {
	reflector := jsonschema.Reflector{
		AllowAdditionalProperties: false,
		DoNotReference:            true,
	}
	var v T
	schema := reflector.Reflect(v)
	return anthropic.ToolInputSchemaParam{
		Properties: schema.Properties,
		Required:   schema.Required,
	}
}

var StopInputSchema = GenerateSchema[StopInput]()
```

The helper reflects a zero value of `T` and copies two parts of the result, `Properties` and `Required`. Each struct field gets a `json` tag for its name and a `jsonschema_description` tag for its explanation. `StopInputSchema` then fills the `InputSchema` field of the `anthropic.ToolParam` sent to the Claude API.